**Q: I own our organization in Claude for Government, so I thought I could change anything on our Config page. One setting says "Locked by your tenant" and I need it different. How do I override it?**

You can't override it as an organization owner. On the organization-level Config page in Claude for Government (**Settings > Config** in the organization view of the admin portal), a setting marked **Locked by your tenant** can be changed only by a tenant administrator. Owning the organization lets you set product behavior for your members, but that role does not extend to locked settings. If you need a different value, ask a tenant administrator to make the change.